**Error: `fallback_credit_token: redemption temporarily unavailable`**

```text
fallback_credit_token: redemption temporarily unavailable
```

This response is a 529 `overloaded_error`, and it means that the token can't be checked at the moment. The other fallback credit token errors are 400 `invalid_request_error` responses, so this one differs in both status and type. Fallback credit is the Claude Platform beta (`fallback-credit-2026-07-01`) for retrying a refused request on another model without paying twice to cache the conversation.